Omit `--workdir`, and the `ant` CLI worker for self-hosted Claude Managed Agents (beta) uses `.`, the current directory, as the place where it downloads skills and where tools read and write files. Any directory you choose has to exist before the worker starts. On macOS the read-only root volume keeps `mkdir` from creating `/workspace`, so use a writable location such as one in your home directory:

```bash
mkdir ~/workspace
ant beta:worker poll --workdir ~/workspace
```